The Video SDK Android runbook in the partner-built Zoom plugin carries a warning about naming: "SDK/API names can drift by version; validate current names against docs/raw-docs before release." The official docs it lists are https://developers.zoom.us/docs/video-sdk/android/ and https://marketplacefront.zoom.us/sdk/custom/android/index.html. The raw docs are directories that it lists as being in the repo, such as `tools/zoom-crawler/raw-docs/developers.zoom.us/docs/video-sdk/android/`. The plugin is published in Anthropic's `anthropics/knowledge-work-plugins` GitHub repository.